**Q: Are the integrations in Claude for PowerPoint read-only? I figured Claude could fetch data for slides but couldn't send anything back.**

They work in both directions. Connectors, the integrations with tools like Google Drive, Notion or Confluence, let Claude read from those platforms and also write to them. In Claude for PowerPoint, Claude can pull data from a connected source to build your slides, and it can write back to those tools when you're done. As an example, Claude could draw on a project page in Confluence to build a status deck, and you could then ask it to write back to Confluence once the deck is finished.